**Zero is the wrong way to say "don't wait"**

A fishing cooperative's catch-report agent is served by a small Go program. The developer wants each look at the queue to come back immediately and reaches for a wait time of 0.

That number is outside the accepted range. On the work poller for self-hosted Claude Managed Agents environments (beta), `BlockMs` (Python: `block_ms`; TypeScript: `blockMs`) sets how many milliseconds each poll waits for work, and a numeric value must be between 1 and 999. Left alone, it gives a 999ms long-poll.

A non-blocking check is requested with a null value, spelled differently in each SDK:

- Go: `param.Null[int64]()`
- Python: `None`
- TypeScript: `null`

So the developer sets `BlockMs` to `param.Null[int64]()` on the poller created by `environments.NewWorkPoller()`. Whether polling ends on an empty queue is a separate option, `Drain`.